**Q: I found a third-party Terraform module I'd like to run next to the Anthropic Terraform provider. What in a configuration could get at my Anthropic credentials?**

The provider's docs name three things: provisioners, `external` data sources, and other providers. All of them can read the Anthropic credentials on the machine, both those in your environment and those in `~/.config/anthropic`.

The docs' advice is to run only configurations and modules that you trust, and that applies to the module you found. For least privilege, they also recommend workload identity federation or a key scoped to one workspace.